**Proving that a Claude Code hook rewrote a Bash command**

The evidence that a PreToolUse hook changed a Bash command is a log line containing `modified tool input keys`, which names `command` along with the other Bash input fields. For a hook that targets test runners, produce that line by launching Claude Code with `claude --debug-file ./claude-debug.txt`, asking Claude to run `npm test`, and opening the file. If you only need to see the hook listed under PreToolUse, run `/hooks`.